**Q: We're moving from the Claude API to a cloud provider. Is appending tool and instruction changes under preserved thinking still the supported approach there, or just a preview?**

It is stable, not a preview, on each of these platforms: the Claude API, Amazon Bedrock, Amazon Bedrock (bedrock-runtime), Claude Platform on AWS, Claude Models on Google Cloud (both Anthropic managed and Google managed), and Microsoft Foundry.

On a model with preserved thinking, such as Claude Opus 5.6 or Claude Sonnet 5.6, keep the same habit after the move: leave `system`, `tools` and earlier messages unchanged, and append updates at the end so Claude's earlier thinking stays valid. One piece does involve a beta. Adding or removing a tool with a `tool_addition` or `tool_removal` block requires the beta header for your case.